Every morning a worker process at a crowdfunding site reads each session's history and sends any payout that looks approved but unfinished. Its rule is simple: an approval in the history means go.

For Claude Managed Agents that rule is too loose. The payout is a custom tool, which the site's code executes, and the history comes from `events.list()`. A `user.tool_confirmation` found there counts only if it has a `processed_at`. Without that value, the worker shouldn't treat the payout as approved.

The worker also has to skip any call that closed before it ran. Two signs show a closed call: the history holds a result that the worker didn't send, or the call's thread has ended. When the confirmation has a `processed_at` and neither sign is present, the worker runs the payout and sends its `user.custom_tool_result`.